A good description for a Claude Code plugin skill avoids vague or generic wording, names concrete scenarios like "create X" and "configure Y", contains the specific trigger phrases a user would actually say, and speaks in third person ("This skill should be used when..."). Anthropic's plugin-dev toolkit lists these as the description checks in the validation checklist of its skill-development skill.